**Questions and answers on Anthropic's retail AI guide**

*Which Anthropic document sets out a structured approach to AI adoption for retail leaders?*

That document is The Enterprise AI Transformation Guide for Retail.

*What does the guide tell a retailer to do first?*

The first part of its three-part approach is to "lay your foundation with stakeholder alignment and governance."

*What follows the foundation?*

Pilots follow, which are small-scale trial projects. The guide's instruction is to "launch strategic pilots designed for quick, impactful wins." The third and final part is to "scale what works while building organizational capability."

*Did Anthropic work with any companies on this approach?*

Yes. By Anthropic's account, the approach was developed alongside retail leaders, and the guide gives Shopify, L'Oréal, and Lotte Homeshopping as examples of them.

*Why, in the guide's view, are retail leaders under strain?*

The guide describes their pressure as intense and traces it to three places. One is financial: retailers operate on "razor-thin margins." Another is competitive: Amazon and digital-native brands (brands born online) are raising what shoppers expect from the customer experience. The last comes from customers themselves, who are "demanding instant gratification with personalized service."

*Which companies appear in which role?*

Amazon appears as a force that elevates customer experience expectations. Shopify, L'Oréal, and Lotte Homeshopping appear as retail leaders that Anthropic worked alongside when it developed the foundation, pilot, and scale approach.